**`NO_PUBKEY BAA929FF1A7ECACE` during Claude Code apt setup**

An `apt update` that stops with `NO_PUBKEY BAA929FF1A7ECACE` is what happens on Debian or Ubuntu when the Claude Code signing key failed to download. The problem can be spotted sooner by inspecting the key file ahead of adding the repository. A genuine Anthropic key shows the fingerprint `31DDDE24DDFAB679F42D7BD2BAA929FF1A7ECACE` and no other. The command that displays it is:

```bash
gpg --show-keys /etc/apt/keyrings/claude-code.asc
```